**Hooks in Claude Code**

Hooks are user-defined commands, HTTP endpoints or LLM prompts that Claude Code fires on specific events in Claude's lifecycle, such as file edits, tool calls or session start. They give more deterministic control over Claude's behavior. A hook can be registered in `settings.json`, in managed policy settings, or in the frontmatter of a skill or agent. Anthropic included hooks among the seven ways of instructing Claude Code covered in its June 18, 2026 article "Steering Claude Code."